**Q: Some of our laptops have both a bootstrap server and a locally set inference connection. Why do Claude Desktop sessions on them wait for the server?**

That behavior came with Claude Desktop v20.24353.0 (2027-01-05), as a change to `bootstrapUrl`, the managed key for bootstrap remote configuration. On a device that has `bootstrapUrl` and also sets its own inference connection, sessions waited for the server once it had named a different connection.

Both conditions matter: the device sets an inference connection itself, and the server has named one that differs from it. If sessions are waiting, compare the connection set on the laptop with the one that your server names.